**Q: I've shipped plenty of SDK integrations, so my instinct is to re-verify Zoom Video SDK names before I release my Flutter app, even if they worked last time. Does the Zoom plugin's runbook agree?**

It does. The Video SDK Flutter 5-Minute Preflight Runbook, part of the partner-built Zoom plugin in anthropics/knowledge-work-plugins, warns that "SDK/API names can drift by version" and tells you to validate current names against the docs or raw docs before release.

For that validation, the runbook lists official documentation at https://developers.zoom.us/docs/video-sdk/flutter/ and https://marketplacefront.zoom.us/sdk/custom/flutter/index.html. It also points to two raw-docs folders in the repo:

```
raw-docs/developers.zoom.us/docs/video-sdk/flutter/
raw-docs/marketplacefront.zoom.us/sdk/video-sdk/flutter/
```